Non-competes, non-solicits, fee-shifting and choice of law are governed by rules that vary materially from one jurisdiction to another. For that reason, an NDA tied to a jurisdiction the team has not configured a posture for should come back flagged, with a note that the triage may not transfer as written. Claude gets this instruction from the nda-review skill in Anthropic's commercial-legal plugin, which takes its governing-law and restrictive-covenant positions from the team's file at `~/.claude/plugins/config/claude-for-legal/commercial-legal/CLAUDE.md`.